**A colleague configures EFS in the Claude Console and I use the Admin API. How do her setting names line up with my fields?**

Enterprise Frontier Safeguards (EFS, in beta) has two workspace settings that decide where its data goes:

| Claude Console | Admin API |
| --- | --- |
| **Sealed Safety Data storage** | `inference_data_privacy.safeguards_storage` |
| **Safety Case and Transcript storage** | `inference_data_privacy.transcripts_storage` |

The second setting holds Transcripts and Safety Cases. Those aren't sealed, so your team can read them. One Google Cloud Storage bucket can serve both purposes. In the Console, she picks the same bucket under each setting when the page shows the second one. In the API, you set `transcripts_storage` to type `external` with the same External Storage `id`, in the same request that sets `safeguards_storage`.